`Anthropic`, `Anthropic.Core`, `Anthropic.Models.Files` and `Anthropic.Models.Messages` are the four namespaces imported by C# code that uploads a file to the Claude Files API and then uses it in a message. Of these, `Anthropic.Models.Files` is the namespace of the Files API types. After the imports, `AnthropicClient client = new();` creates the client. Header-free use of `client.Files` needs Anthropic C# SDK 12.41.0 or later.

```csharp
using Anthropic;
using Anthropic.Core;
using Anthropic.Models.Files;
using Anthropic.Models.Messages;

AnthropicClient client = new();
```